Marisa, in-house AI governance counsel, has just read that a new AI law passed. Her general counsel's first question is what the company has to change, who will do it, and by when.

The reg-gap-analysis skill was written for that question. It belongs to the ai-governance-legal plugin in Anthropic's GitHub repository anthropics/claude-for-legal. The skill diffs a new AI regulation or guidance against the organization's current AI governance posture, meaning that it compares each requirement with what the team already does. That posture comes from the plugin's practice profile: the use case registry, vendor positions, impact assessment practices and AI policy commitments.

Marisa would get back the gaps, their priorities, and a remediation plan with owners and deadlines. Like every output of the plugin, it is a draft for attorney review and not a legal conclusion.